**Q: Mixed macOS and Windows fleet, all under MDM. Same payload format for Claude Code managed settings on both?**

No, the format differs by platform. MDM policies are one of the three ways to deliver Claude Code's managed settings, the organization-wide policy that controls things like which plugins get installed.

On macOS, you deliver a plist, and its top-level keys are the settings keys themselves. For plugin policy, `extraKnownMarketplaces` and `enabledPlugins` would each be a top-level key in the plist.

On Windows, you don't break the settings into separate entries. You store the whole JSON document as a string in a registry value. Build one payload of each kind for your fleet.